Midway through a timed contest, a data analyst rewrites the system prompt of her game-playing agent. A full attempt takes five minutes of a 45-minute session, and she has several more ideas than she has time to run.

The contest is "Agent Battle", a Code with Claude workshop in the `agent-battle/` folder of anthropics/cwc-workshops, where participants configure a Claude Managed Agent to drive a local game bot and collect the most diamonds. For her problem it offers `--eval`, a fast decision-probe loop that tests configuration changes in about 30 seconds before she commits to a 5-minute run.

She can edit the system prompt, skills, MCP servers or model, check the change with `--eval`, and repeat. Roughly ten such checks fit in the time of one full run.